A freelance developer is about to build a small server that lets her client's staff look up warehouse stock from inside Claude.ai. She has two ways to carry messages between her server and Claude.ai and wants to know which to pick before writing any code.

Her server would use MCP (Model Context Protocol), and the choice is its transport. A draft announcement in the GitHub repository anthropics/claude-ai-mcp, at `drafts/announcement-sse-deprecation.md`, answers it in its title: "Streamable HTTP recommended for new MCP servers". It recommends that all new MCP servers use Streamable HTTP transport instead of SSE (Server-Sent Events). Since hers is new, Streamable HTTP is the recommended option.

The document's type is Deprecation, and its status reads "Draft - needs comms review", so she should treat it as draft guidance whose wording was still awaiting review.